The checkout path, passed to the `checkout` lifecycle hook as `CLAUDE_RUNNER_CHECKOUT_PATH`, is the absolute path where the hook must leave a repository's working tree on a Claude Code self-hosted runner. What happens to it afterward isn't fixed: once a session ends, the runner can remove it, move it, or leave it in place. Self-hosted environments, which run cloud sessions on your own infrastructure, are in public beta on Team and Enterprise plans.